Vaulted Claude API keys get no exemption when you clean up a `limited` cloud sandbox in Claude Managed Agents (beta). A vault stores credentials that sessions use, and an API key can be one of them. If the key's owner is the session's organization (the one that runs the session) or an organization on its trusted list, move the calls that depend on the key out of the sandbox and then remove it. The migration steps for `limited` sandboxes leave these keys in place, so their removal is a separate job.